**Decision guide: maintain an agent loop or build on Claude Code? etoro's reasoning**

A team creating internal agents has to choose which parts to build and which to adopt. etoro, a large financial services company, made that choice in the way Anthropic's case study describes, and its reasoning can be read as four questions.

**Where does the hard work sit?** etoro's first fleet of agents ran on an open-source framework. The team's verdict was: "Being early taught us the hard truth: the demo is easy, the loop is everything." The loop here is the engine that runs each agent.

**Who should maintain that loop?** etoro decided not to do so itself and put Claude Code at the center of every agent. CEO Yoni Assia explained: "The engine is Anthropic's full-time job, and it improves every week." The company's engineers were left with what only they could build, namely how agents route work, delegate to one another, judge their own output, and stay safe.

**Is the model's judgment good enough?** The agent decision followed the same reasoning as an engineering call made in January 2026. etoro's engineers concluded then that Claude Opus could do a big part of the initial building, and they picked Claude Opus 4.6 and Claude Opus 4.8, working through Claude Code, for most of the new mobile app. Assia said the team felt Opus had "the best taste and decision-making capabilities."

**How large a team does the platform need?** At etoro, a single engineer pair-programming with Claude brought the internal agent platform from first line of code to company-wide production in ten weeks, with ten releases in nineteen days at peak. The case study says that before Claude this would have taken years.